A developer supporting an online shop keeps an inventory of everything added to the company's Claude setup. A colleague wants an advertising plugin, and the developer needs to write down what it contains and which address it connects to.

The plugin is Ads by Markifact, and its Claude marketplace page lists three items under "What's included". The first is Markifact, a connection to `api.markifact.com`, which is the host name for the inventory. The other two are components named `ads` and `getting-started`. The `ads` component runs paid ads across platforms through Markifact, while `getting-started` teaches how to use the plugin. The developer's entry therefore has one connection and two components: Markifact at `api.markifact.com`, `ads`, and `getting-started`.